**`text_editor_code_execution_tool_result_error`**

`text_editor_code_execution_tool_result_error` is the error shape inside a `text_editor_code_execution_tool_result` block of a Claude Messages API response. It has two data fields. `error_message` is a string or null. `error_code` is one of five values: `invalid_tool_input`, `unavailable`, `too_many_requests`, `execution_time_exceeded`, or `file_not_found`.

```json
{
  "type": "text_editor_code_execution_tool_result_error",
  "error_code": "file_not_found",
  "error_message": null
}
```